A vice president at a mid-sized advisory firm spends her evenings explaining the same transaction to general-purpose tools, and she wants an assistant built for finance work that runs on Claude. One option she can look at is Rogo, a finance research platform powered by Claude and listed on the Claude Marketplace.

Rogo's listing carries the tagline "Work with an analyst who already knows the deal." It presents the product as a thought partner designed specifically for finance and available via Claude, which speaks to her complaint about tools that were made for no field in particular. To pursue it, she can find Rogo on the Claude Marketplace, where the listing invites organizations to contact the team to find the right path to buying it.